`ClientLifecycleMode::Auto` is the rmcp setting that lets a Rust Model Context Protocol (MCP) client negotiate its protocol version with a server. It is passed to `serve_with_lifecycle` on a `ClientConfig`. In this mode the client first probes `server/discover` for protocol version `2026-07-28`, and it falls back to the `2025-11-25` `initialize` handshake. In the code below, `process` is the server's child process.

```rust
let session = config
    .serve_with_lifecycle(
        process,
        ClientLifecycleMode::Auto {
            preferred_versions: vec![ProtocolVersion::V_2026_07_28],
            legacy_version: Some(ProtocolVersion::V_2025_11_25),
        },
    )
    .await?;
```